Deleting the conversation and requesting deletion of the data are the two steps to take after a mishap with business information in an AI tool. Both belong in the response, and both should happen quickly. Claude Academy's AI Fluency for Small Businesses course lists them among the key takeaways of its lesson on using data with AI, under the instruction to act fast when something goes wrong.